**Finding where to cap Claude Tag spending**

Admins looking for spending controls on the Claude Tag settings page won't find them there, which is easy to miss. Claude Tag, Claude in a team's Slack channels, has a monthly organization-wide limit, a default for channels that lack their own limit, and a spend row for every channel. If a row has no usage bar and reads "No spend limit", that channel's limit was set to none and the organization-wide limit alone governs it. All of this lives on the Usage page.